**Q: I thought effort on the Claude API was one global setting for the whole app. Do I really have to lower it everywhere to cut thinking time?**

No. When thinking makes up most of the output, lowering effort is the lever, and it can be set per message where turns differ, so an easy turn and a hard turn needn't get the same level. Subagents running side by side can also each have their own model and effort.

Wherever you lower it, you are trading capability directly for time, so quality has to be checked on your eval. Measure two things on the latency side as well: the typical wait and the slow tail, meaning the few tasks that take far longer than the rest.